The "General Skill 5-Minute Preflight Runbook" is a checklist in the Zoom plugin for Claude, which lives in the partner-built folder of Anthropic's knowledge-work-plugins GitHub repository. Its file is `skills/general/RUNBOOK.md`. It is meant to be used before deep debugging, and also before troubleshooting integrations that span multiple Zoom products. The runbook describes itself as an operational convention that is recommended, not as a required skill file. The entrypoint of the skill it accompanies is `SKILL.md`.